**Are workspace rate limits only about request counts?**

*I figured a workspace rate limit meant requests per minute and nothing else. Our problem is a few jobs with huge prompts. Does that leave me stuck?*

No, tokens can be limited too. A Claude Platform workspace rate limit can restrict requests per minute, input tokens per minute, or output tokens per minute, and input tokens per minute is the one that addresses large prompts.

To set it, go to the Rate limits page in the Claude Console at `platform.claude.com/spending/rate-limits`. Choose the workspace from the **Workspace** dropdown menu, then click **Edit** next to the model those jobs use. The value can keep the workspace under your organization's limits, but it won't raise them.